A coworking-space chain has a sync job that retires a login record and opens a fresh one whenever it sees that a secret was swapped. The calendar login that Claude uses from Slack now has many duplicates, all carrying one identifier.

The job assumes too much about the Claude Tag Activity Feed event `ccr_agent_proxy_credential_rotated`. A new `id` follows when a person enters a secret in claude.ai. For an `oauth2_authorization_code` credential, a sign-in or an automatic renewal records the same event, but the credential's `id` stays as it was and the event has no Bundle ID.

The fix is to compare `previous_credential_id` (the `id` before the change) with `credential_id` (the `id` after it) before opening a record, and to tolerate a missing Bundle ID, which normally sits in `profile_id`. The Claude Tag API is in beta and limited to Claude Enterprise organizations.